`/claude-api upgrade python` is the Claude Code command for migrating a project from `0.x` to v1 of the Anthropic Python SDK. Run inside the project, it lets Claude Code make the edits that the v1 changes call for. The developer then reviews the resulting diff. For people who use Claude Code, this is the fastest route through the v1 migration.

```
/claude-api upgrade python
```